**Checklist: moving a streaming chat assistant to Claude Haiku 5.5**

This checklist is for a Python application that streams Messages API responses and is changing its model to `claude-haiku-5-5`. It covers streaming refusals, in which a safety classifier halts a response in progress for a possible policy violation.

**1. Confirm that refusals still apply on your platform.** If the assistant runs on Microsoft Foundry, Amazon Bedrock, Amazon Bedrock (bedrock-runtime), or either the Anthropic managed or the Google managed version of Claude Models on Google Cloud, Messages API streaming refusals are available for all models. These platforms have no Managed Agents listing for the feature.

**2. Review the fallback plan.** Fallback means continuing a refused request on another model. Server-side fallback does this inside the API, and Claude Haiku 5.5 doesn't have it. Client-side fallback does it in the SDK, but with Claude Haiku 5.5 it retries only some of the refusals that occur in a stream. The Client-side fallback reference lists the covered ones for each SDK.

**3. Keep a handler for refusals that reach the user.** The stream finishes with `stop_reason` set to `"refusal"`:

```python
with client.messages.stream(
    model="claude-haiku-5-5",
    max_tokens=1024,
    messages=messages,
) as stream:
    for text in stream.text_stream:
        print(text, end="", flush=True)
    response = stream.get_final_message()

if response.stop_reason == "refusal":
    messages.pop()
    print("\n[This response was stopped. Try rephrasing your message.]")
else:
    messages.append({"role": "assistant", "content": response.content})
```

Here `client` is an `anthropic.Anthropic()` instance and `messages` is the conversation history. The `pop()` call matters because later requests to the same model keep getting refusals while the declined turn stays in the history.

**4. Log the details from the right event.** `stop_details`, which holds `category` and `explanation`, comes on `message_delta`. Both values can be `null`.